**Running `prefix_diff.py` against a repository**

```text
python3 shared/preserved-thinking-migration/prefix_diff.py --scan path/to/repo
```

Given `--scan` and a path, this Python script searches application source for code likely to edit content already sent to the Claude API, which breaks preserved thinking on models including Claude Fable 5.1 and Sonnet 5.5+. Each match is printed as `file:line`, grouped by cause. A match is only a regex lead: read it, then confirm it with the pair diff (the script's comparison of consecutive captured requests) or the API's response before reporting it as a finding.